A counsel who supports the sales team needs to record positions for customer deals but has no wish to describe his role, team and approval chain all over again.

The cold-start-interview skill in the commercial-legal plugin of Anthropic's anthropics/claude-for-legal repository takes a `--side` flag for this:

```
/commercial-legal:cold-start-interview --side sales
```

With `--side sales` or `--side purchasing`, the skill re-runs only the playbook section of the interview, calibrated to that side. The answers go to the matching subsection of the practice profile, `### Sales-side playbook` or `### Purchasing-side playbook`. It does not re-ask practice setting, role, integrations, team details or the escalation matrix, because those are side-agnostic. It also updates the `**Active side:**` marker in `## Playbook` to `sales`, `purchasing` or `both`, reflecting whichever sides are populated after the run.